**A plugin's `updated_at` jumped yesterday, yet nobody uploaded anything. What else could have moved it?**

Two other events do that in the Claude Enterprise Plugins API. One is a change of the served version, the version members receive. The other is the plugin becoming pinned, when `served_version_pinned` switches from `false` to `true` and stays there. An earlier stored version could also be the cause: a waiting version moves `updated_at` when it becomes the served version, and not necessarily when it is stored. Otherwise, storing a new version normally moves the timestamp.

You can rule out three things. Changes to installation settings, changes to shares, and a change to `content_scan` alone all leave `updated_at` as it was.